A natural history museum has written rules for its exhibit labels, and its developer wants Claude to follow them in three places: the kiosk backend, the curators' chats, and the repository where the label templates are edited. A custom Agent Skill, a directory of instructions and optional resources that Claude loads when relevant, fits all three, but each product installs it differently.

- **Kiosk backend on the Claude API:** create and upload the Skill through the Skills API, at the `/v1/skills` endpoints.
- **Curators on claude.ai:** upload it as a zip file. This needs a Pro, Max, Ultra, Team or Enterprise plan with code execution enabled.
- **Repository work in Claude Code:** leave it as a directory on the filesystem, in `~/.claude/skills/` or `.claude/skills/`. No API upload is involved.